Code execution tool versions on the Claude API, currently `code_execution_20250825`, `code_execution_20260120` and `code_execution_20260521`, deserve a check whenever an integration adopts a new Claude model. Anthropic does not guarantee that an older version will remain compatible with newer models. The recommended practice has two parts: confirm tool version and API support for the new model, then use the newest version that the integration is able to support.